**Q: The compiler rejects `response.content[0].text` after my Claude API call. Surely the reply is just text? Are the SDK's types broken?**

The types are behaving as designed. In the Claude API TypeScript SDK, `response.content` has the type `ContentBlock[]`. `ContentBlock` is a discriminated union, meaning a set of block shapes told apart by their `type` field. Until you check that field, TypeScript cannot know that a given block has a `text` property, so `content[0].text` is an error.

Narrow on `.type` first, then read `.text`:

```typescript
for (const block of response.content) {
  if (block.type === "text") {
    console.log(block.text);
  }
}
```

Inside the `if`, the compiler treats `block` as a text block and accepts the access. The loop also visits every block in the response, where index 0 would cover only the first.